**Briefing: "How to control costs and show ROI for Claude Code on Google Cloud"**

**What it is.** An on-demand technical webinar on claude.com. Its featured speakers are Roy Arsan, Applied AI, Anthropic, and Ivan Nardini, Developer Relations Engineer (AI/ML) at Google Cloud. ROI in the title stands for return on investment.

**The problem it addresses.** According to the webinar, teams that run Claude Code at scale eventually get the same two questions: "What is this costing us, and are the results worth the investment?" The session sets out to show how to answer both.

**How it proceeds.** The work comes in two stages. First, the Claude apps gateway is configured on Google Cloud so that it governs spend and access. Second, the webinar shows how to take the data that this gateway produces and turn it into a business case "that holds up under scrutiny."

**What gets measured.** Two of the webinar's learning topics concern measurement:

- *Return.* Viewers learn to show the return on a Claude Code on Google Cloud investment by linking usage data to productivity signals, meaning indicators of development output. The examples named are commits, pull requests and cost per commit.
- *Adoption.* Viewers also learn to measure AI adoption across an organization. The measures named include active developers, session counts, and the ways in which teams are using skills and plugins.

The adoption measures describe who is using Claude Code and how, while the productivity signals tie that usage to the work that developers produce.